**Groups as the link between teams and custom roles**

Organization settings > Groups is where a Claude Enterprise admin connects custom roles to teams. Clicking "Add group" creates a group, and the admin makes one for each team or tier in the access plan. Each group is then assigned to the custom roles created earlier under Organization settings > Roles, and members are added to the appropriate groups. The roles' capabilities take effect only for members whose role is set to "Custom"; User, Admin and Owner members get permissions from those roles directly.